A sales lead for payroll software hears a prospect say the company will hire a bookkeeper, and another say it will hand the whole job to an outside firm. Neither is buying a rival product, and he is unsure how to record what he lost to.

The competitive-brief skill in Anthropic's product-management plugin (anthropics/knowledge-work-plugins) calls these substitute solutions: entirely different ways users solve the underlying need. It gives three examples. One is hiring a person instead of buying software, as his first prospect did. Another is using a general-purpose tool such as Excel or email instead of a specialized one. The third is outsourcing the process entirely, as his second prospect did.

Substitute solutions form the fourth level of the skill's competitive set, after direct, indirect and adjacent competitors, so both losses have a place in a competitive analysis.